A Java type such as `String` or `List<String>` says nothing about date formatting or minimum list length. To add such type-specific constraints to the JSON schema that the Claude Java SDK derives for structured outputs, annotate the fields:

```java
static class Meeting {
    @Schema(format = "date")
    public String day;

    @ArraySchema(minItems = 1)
    public List<String> attendees;
}
```

Both annotations, `@Schema` and `@ArraySchema`, belong to Swagger Core (OpenAPI 3) and are imported from `io.swagger.v3.oas.annotations.media`. Only constraint keywords that structured outputs supports get through the SDK's local schema check.